**Q: Writing my first skill for an anthropics/commerce-agents shopping agent. I should list example customer phrases in the description so it gets picked, right?**

No, leave them out. In these reference agents the description names the request class, meaning the kind of request the skill handles, and it carries no sample utterances. A skill is a directory that holds a file called `SKILL.md`. The file opens with frontmatter containing two fields, `name` and `description`, and the body follows:

```markdown
---
name: <skill name>
description: <the request class this skill handles>
---

<body>
```

The function `parse_skill_md` in `commerce_common/skills.py` parses that file. Existing skills sit in `shopping-agent/skills/` and `merchant-agent/skills/`.